The policy-starter skill belongs to the ai-governance-legal plugin in Anthropic's claude-for-legal GitHub repository, and it drafts an AI usage policy for attorney review. Its instructions have Claude run a scope interview before any drafting begins. In that interview Claude lays out the possible policy sections as a checklist, the user chooses which ones the draft should contain, and Claude builds only those. The skill is explicit that Claude must not settle the list in advance: "the user picks, you build. Do not pre-decide." A user starts it with a command such as:

```
/ai-governance-legal:policy-starter "we need an AI policy for our 30-lawyer firm"
```